# Worked example: phasing a Java uplift with modernize-brief

Suppose a team uses the code-modernization plugin from `anthropics/claude-plugins-official` to move a Java system to a newer version of the same stack, a move the plugin calls an uplift. The modernize-brief command must produce the phased plan, whose default uplift order is leaf-first: libraries before the apps that use them.

**No catalog yet.** `DELTA_CATALOG.md`, the record of version deltas, is required for this target and is missing. The command has Claude produce it first, through the version-delta-analyst agent or by taking this command through its delta-catalog step:

```
/code-modernization:modernize-uplift $system <source> $target_stack
```

Claude is told to wait for the result, to write no brief until the catalog exists, and not to guess at deltas.

**The tests.** Assume the catalog shows JUnit 4 without the vintage engine, unsupported on the target. The test harness counts as a prerequisite, not a leaf, so migrating it becomes Phase 1 by itself.

**The shared delta.** Every consumer also faces `javax` to `jakarta`. A dependency delta shared by all consumers forces a coordinated cut, so it gets its own cross-cutting phase.

**The boundary.** `PREFLIGHT.md` holds the Check 6 scope boundary: whether the source is a slice of a larger codebase, and what outside code depends on code inside it. Assume it shows one library with outside consumers. The phase touching that library must state a decision: keep it buildable for old and new consumers (multi-targeting, publishing both), widen the scope to include the consumers, or schedule the break. Silent migration in place is ruled out.

The uplift command re-applies these three overrides at execution, and the two must never disagree.